**Q: Two documents in my production give different dates for the same meeting. I figured the litigation-legal /chronology skill picks the more reliable one. Is that how it works?**

That is not how it works. Resolving contradictions is one of the things that the /chronology skill in the litigation-legal plugin, in Anthropic's repository anthropics/claude-for-legal, says it does not do. When two documents say different things about when an event happened, the skill tells Claude to put both entries in the chronology with a flag. Resolution is counsel's call, and it may require a witness interview or further discovery.